`CLAUDE_STREAM_IDLE_TIMEOUT_MS` is a Claude Code environment variable that configures the threshold of the streaming idle watchdog, the check that watches for a stream going idle. It was added in Claude Code 2.1.84 on March 26, 2026. The default threshold stated for that release was 90 seconds, which applied when the variable was left unset.